Two hundred lesson handouts go to Claude in a single bulk submission from a woodworking-course platform. Its Go developer, needing a beta capability, has started a loop meant to stamp the beta's name onto each of the two hundred requests.

That loop is unnecessary. For the Message Batches API in the Claude Go SDK, betas are named at the batch level. `BetaMessageBatchNewParams` carries the `Betas` field, a `[]anthropic.AnthropicBeta` slice, and the batch is created through `client.Beta.Messages.Batches`.

```go
// requests is a []anthropic.BetaMessageBatchNewParamsRequest
batch, err := client.Beta.Messages.Batches.New(ctx, anthropic.BetaMessageBatchNewParams{
    Betas:    []anthropic.AnthropicBeta{"output-300k-2026-03-24"},
    Requests: requests,
})
if err != nil {
    log.Fatal(err)
}
fmt.Println(batch.ID)
```

The beta shown here raises the `max_tokens` cap to 300,000 for batches on supported models. Claude Opus 5.6 and Claude Sonnet 5.6 are not supported.